**Q: Python snippet for making a vault in Claude Managed Agents? Also, is `metadata` required?**

A vault holds one end user's credentials (beta, header `managed-agents-2026-04-01`). With the Python SDK:

```python
vault = client.beta.vaults.create(
    display_name="Alice",
    metadata={"external_user_id": "usr_abc123"},
)
print(vault.id)  # "vlt_01ABC..."
```

`metadata` is optional. Its purpose is to tie the vault back to your own user records, as `external_user_id` does here. Note the access model before you store anything: vaults and credentials are scoped to the workspace, so any API key that has access to that workspace can reference this vault when it creates a session. Revoking access means deleting the vault or the individual credential.